An admin setting up single sign-on (SSO) for Claude needs a place to define the primary SSO connection. The same place also covers policies that reach across several Claude or Claude Console organizations once they've been joined under one parent organization, which is the entity that stores their shared SSO settings. Both kinds of setting are found in the Authentication section.